**Questions and answers about the session "The thinking lever"**

*Which Code w/ Claude 2026 session deals with how much Claude reasons?*

That session is titled "The thinking lever". It belongs to Anthropic's Code w/ Claude 2026 event, and its page on claude.com is titled "The thinking lever | Session | Code w/ Claude 2026".

*What new decision does it say developers face?*

According to the session's description, developers now have to decide how much reasoning Claude should do for a given task. The description calls this "a new decision".

*What creates that decision?*

Two things are credited with it in the description: adaptive thinking and effort controls. Both are presented as giving the developer a say in how much Claude reasons.

*What would a developer learn about by watching?*

The stated coverage is thinking budgets, effort levels, and "the cost, latency, and quality tradeoffs involved." A developer who is weighing the expense of a task, the wait for an answer and the standard of the output is looking at the same three factors that the session names.

*Can the session be watched after the event?*

A recording is offered. The session's page on claude.com includes a "Watch recording" option alongside the two-sentence description of what "The thinking lever" covers.